Writing an onboarding guide for his agency, Luc describes all of Claude for M365's diagnostics to Anthropic as passing through one filter. A developer reviewing the guide flags the line, because there are two filters that work in opposite ways.

Traces and logs go through an allowlist. Before sending them to Anthropic, the add-in removes every field that is not on that list. As a result they exclude conversation text, document contents, file names, and the names of the organization's connectors and their tools.

Metrics are handled by removal instead. Before sending them, the add-in strips a list of fields, and that list includes file names and connector names.

Luc's corrected wording is that traces and logs keep only approved fields, while metrics drop listed fields. A custom OpenTelemetry collector set in the manifest, for example, is a different path that skips the allowlist by design.